**Why the first call of a session costs more**

An escape-room company's hint bot sends Claude Sonnet 5 a 100,000-token puzzle script with every player question. After turning on reuse of that repeated text, the developer sees a first request priced above the normal rate and suspects a billing mistake.

The charge is expected. With prompt caching, storing content (a write) and reusing it (a read) have separate prices on Claude Sonnet 5:

| Operation | Per MTok | 100,000 tokens |
| :-- | :-- | :-- |
| Base input | $2 | $0.20 |
| 5-minute cache write | $2.50 | $0.25 |
| 1-hour cache write | $4 | $0.40 |
| Cache read | $0.20 | $0.02 |

MTok means one million tokens. Both writes cost more than base input, and the savings come from reads: each read of the script costs $0.18 less than sending it uncached. These rates are Claude Sonnet 5's; cache read pricing differs by model.